**Putting a traveler's question into the first message**

Students heading abroad type questions into a language school's trip companion, and one of them asks, "What's the weather in Paris?" The Go backend holds that sentence as a string and has a weather tool ready. What remains is wrapping the string so that it opens the conversation with Claude.

The Anthropic Go SDK's tool runner, which runs the tool use loop automatically, is in beta, and its opening user turn is built with the Beta helpers. `anthropic.NewBetaTextBlock` wraps the text, `anthropic.NewBetaUserMessage` makes that block a user turn, and the turn goes in a slice of `anthropic.BetaMessageParam`:

```go
Messages: []anthropic.BetaMessageParam{
    anthropic.NewBetaUserMessage(anthropic.NewBetaTextBlock("What's the weather in Paris?")),
},
```

This `Messages` field sits inside `anthropic.BetaMessageNewParams`, which is nested in the `anthropic.BetaToolRunnerParams` value given to `client.Beta.Messages.NewToolRunner`.